**`BOControllerError_*` codes in the Zoom Windows Meeting SDK**

`BOControllerError_*` values are the breakout room (BO) error codes of the Zoom Windows Meeting SDK. The partner-built Zoom plugin's troubleshooting guide for v6.7.2.26830 lists eight:

| Code | Name | Meaning |
|---|---|---|
| 0 | `BOControllerError_NULL_POINTER` | BO controller is null, SDK not initialized |
| 1 | `BOControllerError_WRONG_CURRENT_STATUS` | Incorrect current status |
| 2 | `BOControllerError_TOKEN_NOT_READY` | Token is not ready |
| 3 | `BOControllerError_NO_PRIVILEGE` | No privilege |
| 4 | `BOControllerError_BO_LIST_IS_UPLOADING` | BO list is uploading |
| 5 | `BOControllerError_UPLOAD_FAIL` | BO list upload failed |
| 6 | `BOControllerError_NO_ONE_HAS_BEEN_ASSIGNED` | No user assigned to BO |
| 100 | `BOControllerError_UNKNOWN` | Unknown error |